**Usage and Cost API versus Claude Code Analytics API: aren't these the same thing under two names?**

They are separate APIs with different scopes. The Usage and Cost API was released on August 18, 2025 so that administrators could programmatically monitor their organization's usage and cost data. The Claude Code Analytics API launched on September 10, 2025 and was specific to Claude Code: it gave organizations programmatic access to daily aggregated usage metrics, including productivity metrics, tool usage statistics and cost data.

Cost data appears in both. Choose the Usage and Cost API for organization usage and spend, and the Claude Code Analytics API for daily figures on Claude Code.